# Decision guide: is your application ready to leave the hosted Managed Agents service?

Claude Managed Agents can run as Anthropic's hosted service or on a self-hosted server, which you request access to through your Anthropic account team. Both expose the same routes, event stream, and error format, so one SDK talks to either. The questions below show how much work a move to a self-hosted server involves.

**Do you create cloud environments?** A self-hosted server has none, and it answers the creation request with a `400` error. You need to be prepared to create a `self_hosted` environment and deploy workers for it.

**Does a webhook drive your workflow?** Your server will never send one. The replacement has two parts: the application follows sessions on the event stream, and workers poll for work.

**Do you rely on workload authorization grants that Anthropic signs?** These are unavailable, because a self-hosted server acts as its own token issuer. Plan to have the server sign a token for each agent.

**Do you need existing resources or session history?** The server has its own database, and that database begins empty. Neither resources nor past sessions can be imported from the hosted service. Agents, skills, vault credentials, and memory stores have to be created again, and the client needs the new IDs.

**Does your team inspect resources in the Claude Console?** Resources on a self-hosted server are not shown there. The team would use the console on your server.

**Do you use web tools or fast mode?** Features such as these also depend on the inference provider that your server uses, so check the provider before committing.

An application that answers "no" to most of these keeps much of its SDK code. Each "yes" is a migration task to schedule.